# Questions about long-running SSH sessions in Claude Desktop

An SSH session lets Claude Desktop run Claude Code on a remote machine. These answers concern tasks that you leave running there.

**I heard the remote sign-in lasts 30 days. Can I count on that?**
No. A sign-in of up to 30 days goes to some plans and organizations only. Where it applies, you receive it at your next sign-in to Desktop with an SSH connection saved. Desktop doesn't tell you whether you have it.

**Where do I see the time remaining on the sign-in?**
Desktop doesn't show it. For that reason, a task that must not stop belongs in a cloud session, not in an SSH session.

**My task posts results through a connector. May I quit Desktop?**
Keep Desktop connected. Calls to connectors usually travel through Desktop and can fail while it's disconnected from the remote machine.

**Does the same apply to workflows?**
Yes, if the task starts one. A new workflow can fail while Desktop is disconnected, so stay connected.

**The task is done, but the session still uses memory on the remote machine. How do I release it?**
Archive the session at a moment when Desktop is connected to that machine. Confirm that the work has finished first, because archiving or deleting a session while connected stops its task.

**Can the cleanup happen without me?**
Turn on the **Archive inactive sessions** setting, and Desktop archives old sessions for you.